**Q: A few developers have Docker access on the box running our Claude Enterprise MCP tunnel, but no root. That keeps the tunnel's secrets safe from them, doesn't it?**

Don't count on it. Treat access to Docker as root access on that host.

In a Docker Compose deployment, the secrets live in `data/`: the TLS key, the connect token and the CA key. The CA (certificate authority) key is absent only if you use your own server certificate.

Protect the directory with your file-permission and encryption-at-rest controls. Keep an encrypted backup of it as well, and renew that backup whenever you get a new CA or a new token.